Channel selection in the campaign-plan skill of Anthropic's marketing plugin follows one rule: choose channels by where the audience is, not where the marketer is most comfortable. Five criteria apply. They are where the target audience spends time; the buying stage being targeted, which separates awareness channels from conversion channels; the budget, since paid channels require spend while owned and earned channels require time; the content assets already on hand or producible; and what has worked in the past, with reference to historical data if it is available.